An app that shows an agent's progress to a user needs a moment at which to learn that the latest turn was declined. In Claude Managed Agents, in beta on Claude Platform on AWS and the Claude API, that moment comes when the session goes idle, because a turn that a safety classifier refuses simply ends there. The app should read the refusal fields, `stop_details.type` and `stop_reason.type`, from the event that marks this change in the session's stream, which is `session.status_idle`.